The TheySaid usability testing plugin for Claude has a set of project and analysis tools. Those named for projects are `list_projects`, `project_overview`, `project_stats`, `project_estimated_duration` and `cross_project_comparison`. Two are breakdowns, `channel_breakdown` and `question_breakdown`. The set also contains `get_question`, `recent_responses`, `generate_chart`, `flag_result` and `insight_video_metadata`, which brings these project and analysis tools to twelve.